A reader of any entry in the GitHub repository anthropics/claude-code-playground should find, in its README, the name of the public model used and an explanation of how the entry was built, in the layout of `_template/README.md`. Separately, the contributor must get the private repository's pre-flight scan to pass locally. These two requirements close the pre-flight checklist, `_template/PREFLIGHT.md`, which is worked through before a pull request is opened.